**Handling blocking async callbacks in the Anthropic Java SDK**

Callbacks that block call for an executor owned by the application. By default, the Anthropic Java SDK runs callbacks chained onto async futures on a pool capped at 64 threads, and once every thread is busy, work falls to the thread that submits it, possibly the caller. The way to substitute a different executor arrived in version 3.12.0, released on 2026-11-20, as the client option named `completionExecutor`.